**Q: Writing a config file that maps our tiers to models for Claude in Amazon Bedrock. I've put `claude-sonnet-5` and `claude-haiku-4-5` as the values. Are those right for the `bedrock-mantle` endpoint?**

Both values are missing a piece. On Amazon Bedrock's `bedrock-mantle` endpoint, which serves Claude through the Messages API, each Claude model ID begins with the provider prefix `anthropic.`. Your two entries should read `anthropic.claude-sonnet-5` for Claude Sonnet 5 and `anthropic.claude-haiku-4-5` for Claude Haiku 4.5. The prefixed string goes in the `model` field of the request body, for example:

```json
{
  "model": "anthropic.claude-haiku-4-5",
  "max_tokens": 1024,
  "messages": [
    {"role": "user", "content": "Hello, Claude"}
  ]
}
```

Any other Claude model you add for this endpoint takes the same prefix.